January 8, 2027 was the later of the two dates on which access to the Claude Science desktop app ended, and it applied to Enterprise plans. An admin checking when an Enterprise organization lost the standalone app should use that date rather than December 16, 2026, which was the cutoff for Pro, Max, Ultra and Team plans.